**`client.beta.sessions.events.stream` for live delegation**

`client.beta.sessions.events.stream` opens the event stream of a Claude Managed Agents (beta) session as a context manager in the Anthropic Python SDK. Matching on `ev.type` separates spawns, delegations, reports and orchestrator messages. The newest `agent.message` text is kept as the final answer, and the loop ends on `session.status_idle`.

```python
# client = anthropic.Anthropic(); session is a multiagent session
BETAS = ["managed-agents-2026-04-01"]

def text_of(content):
    return "".join(b.text for b in content or [] if b.type == "text")

final_answer = ""
with client.beta.sessions.events.stream(session.id, betas=BETAS) as stream:
    for ev in stream:
        match ev.type:
            case "agent.message":
                if text := text_of(ev.content).strip():
                    final_answer = text
            case "session.thread_created":
                print(f"[spawn] {ev.agent_name} ({ev.session_thread_id})")
            case "agent.thread_message_sent":
                print(f"[delegate -> {ev.to_agent_name}]")
            case "agent.thread_message_received":
                print(f"[report <- {ev.from_agent_name}]")
            case "session.status_idle":
                break
```